A county's new deputy CIO, Marcus, needs to stand up a workspace for the parks department, hand out seats, cap what each team spends and occasionally step in when a department's own admin is on leave. He wonders whether that takes several different permissions.

One grant covers it in Claude for Government: being a tenant administrator, a member of the list of people with tenant-level access. That membership opens every page of the tenant admin portal, so Marcus can create organizations, configure sign-in and provisioning, write routing rules, distribute seats, set spend caps and set tenant-wide configuration. For the days when a department admin is away, he can also open any organization's admin view and act on behalf of that organization.